**I sent the identical request again with the 1-hour duration, saw a full cache read, and assumed my 5-minute entries were upgraded. Eight minutes later: a miss. What happened?**

The read was real, but nothing was upgraded. When a conversation is in Claude's prompt cache at 5 minutes, a 1-hour request that adds no new content reads those 5-minute entries and does not extend them to an hour. Anthropic's October 21, 2026 tests on the Messages API, covering Claude Fable 5.1, Claude Opus 5.5, Claude Sonnet 5.5 and Claude Haiku 5.5, showed your exact sequence: the unchanged 1-hour request read the entries in 31 of 31 cases, and the same request sent 8 minutes later read nothing in 12 of 12.